"A quickstart to measuring the return on your Claude Code investment" is a guide by Kashyap Coimbatore Murali, kept as `claude_code_roi_full.md` in Anthropic's claude-code-monitoring-guide GitHub repository. It supplies pseudocode that answers five sample business questions with Claude Code telemetry. The questions cover ROI on Claude Code per developer, how developer tenure correlates with effective usage, whether to switch from pay-as-you-go to subscription plans, where developers get stuck with the tool, and how Claude Code affects MTTR for bug fixes, which the guide computes as average bug resolution time.